A managing partner receives a draft AI usage policy from an associate and asks, before reading a single rule, where the language came from and how recent it is. If the associate used the policy-starter skill in the ai-governance-legal plugin of Anthropic's claude-for-legal GitHub repository, the answer is near the top of the document. The skill tells Claude to place a Sources block there, directly under the header. It is a table of the model policies, guidance and regulations the draft drew from, with four columns:

| Source | URL | Accessed | What the draft took from it |
|---|---|---|---|
| ABA Formal Op. 512 | [url] | [date] | Disclosure and competence framing |
| Colorado SB 24-205 | [url] | [date] | High-risk AI definition |

The partner can see each origin, the date it was accessed and what it contributed.